**I assumed encrypting with our own key would block the Compliance API from returning local transcripts. True?**

Not while the key is usable. For Claude Enterprise organizations with customer-managed encryption keys, transcripts of local sessions (those run on users' machines) are encrypted under the organization's key and returned as usual. Behavior changes when the key cannot be used, for example because it was disabled or revoked or cannot be reached. In that state, `GET /v1/compliance/apps/sessions/local/{session_id}/messages` answers 503 Service Unavailable for the affected pages instead of transcript content, and those messages are never reported as `not_captured`. The list endpoint and the single-session metadata endpoint keep working throughout.